**Q: I'm writing error handling for a Claude Messages API client. What are the exact strings for errors about clashing tool names and unresolved tool references?**

Each has its own error-detail object, and each object has a single field called `error_code`.

For a tool name conflict, the object is `ToolNameConflictErrorDetails`:

```json
{"error_code": "tool_name_conflict"}
```

An unresolved tool reference uses `ToolReferenceUnresolvedErrorDetails`:

```json
{"error_code": "tool_reference_unresolved"}
```

In your handler, match on `"tool_name_conflict"` and `"tool_reference_unresolved"` exactly as written, in lowercase with underscores. The Messages API defines no further fields on either object, so the code string is all that these two error-detail types give you.